A team that runs one service in Python and another in TypeScript can look up Claude models the same way in each. Automatic pagination during iteration works in both languages when listing models, so neither service needs its own paging logic. The Models API method names match across the two Anthropic SDKs as well: `models.list` for going through models and `models.retrieve` for a single one.